**Worked example: where did the subagent's work go?**

A developer's TypeScript Agent SDK app delegates two refactoring jobs through the `Agent` tool and wants to point the user to each one. Both results have the type `AgentOutput`, whose `status` is `"completed"` for a finished task, `"async_launched"` for a background task, or `"remote_launched"` for a task that Claude Code dispatched to a cloud session.

The first result says `"completed"`. The subagent's answer is in `content`, an array of text blocks that may carry `citations`. Alongside it come `agentId`, `prompt`, `totalToolUseCount`, `totalDurationMs`, `totalTokens` and `usage`. Of the optional fields (`agentType`, `resolvedModel`, `modelsUsed`, `toolsUsed`, `toolStats`, `worktreePath`, `worktreeBranch`), the last two matter here. This subagent ran in an isolated worktree that Claude Code kept, so `worktreePath` tells the app where to find it. Claude Code created the worktree with git, so `worktreeBranch` is set too.

The second result says `"remote_launched"`. It has no `content`. It provides `taskId`, `sessionUrl`, `description`, `prompt` and `outputFile`. The app shows `sessionUrl`, which links to the cloud session, and stores `taskId`, which identifies it.

```typescript
import type { AgentOutput } from "@anthropic-ai/claude-agent-sdk/sdk-tools";

function locate(out: AgentOutput): string {
  if (out.status === "remote_launched") {
    return `${out.description}: ${out.sessionUrl} (${out.taskId})`;
  }
  if (out.status === "completed") {
    if (!out.worktreePath) return "No worktree kept";
    return out.worktreeBranch
      ? `${out.worktreePath} on ${out.worktreeBranch}`
      : out.worktreePath;
  }
  return out.outputFile;
}
```

The final line covers the background case, where the function returns `outputFile`.